**Question:** I have it in my notes that `--system-prompt-file` is for print mode only. So loading a system prompt from a file in a normal interactive Claude Code session is impossible?

**Answer:** Your notes match what the Claude Code docs once said, but that statement was corrected. With Claude Code 2.1.69 (March 5, 2026), the documentation was updated to clarify that both `--system-prompt-file` and `--append-system-prompt-file` work in interactive mode. Until then it had described them as limited to print mode (`-p`). The release listed this as a documentation clarification, so you can update your notes and use either flag when you start an interactive session.